A wedding-planning assistant builds its request bodies with a serializer that writes `null` for any unset field. The opening message succeeds, yet every follow-up gets a 400 error, even though the developer cleared the instructions and tool list before sending.

The assistant uses message threads, a Claude API beta (header `message-threads-2026-08-12`) in which a create request stores the conversation and continue requests add to it. `system` and `tools` are create-only fields. They go on the create request, together with any `cache_control` breakpoints placed on them, and the thread keeps those values for later turns.

Including either field on a continue request returns a 400 error, and `null` counts as including it. The serializer has to drop both keys entirely whenever `thread` is `{"type": "continue", ...}`. They reappear only in a new create request, such as a replay of the full conversation.